**Q: The Helm chart for my Claude Enterprise MCP tunnel keeps saying "gateway". Is that a separate deployment from the tunnel client?**

No. In a Claude Enterprise MCP tunnel deployed to Kubernetes with Helm, every pod contains two components: the tunnel client and the proxy (`mcp-proxy`). The chart applies the name `gateway` to two things, the pods and the proxy that runs inside them.

Both meanings appear in `values.yaml`. The key `gateway.replicaCount` changes how many tunnel clients an install runs, since each pod carries one, while `gateway.image` selects the proxy's image, `tunnel-gateway`. The tunnel client's own image, `tunnel-client`, is set under `tunnel.client.image`.